A gym's booking assistant has decided that one member's conversation can't rely on server-side memory. Its first fallback attempt reused the short request, so the reply was written without the instructions or the earlier messages.

The assistant had been using message threads, the Claude Messages API beta in which continue requests omit `system` and send only new messages. After a conversation falls back from its thread, each request has to be a plain Messages request that carries everything. It sends `system` and the full history plus the new messages, with no `thread` field and no `message-threads-2026-08-12` beta. In Python:

```python
reply = client.beta.messages.create(
    model="claude-opus-5-6", max_tokens=16000, cache_control={"type": "ephemeral"},
    system=SYSTEM,
    messages=history + new_messages,
)
```

`history` is the assistant's own copy of past turns and `new_messages` is the current one. The same call serves every remaining turn of that conversation.